A revenue accountant may want to confirm that the terms in a signed contract agree with what the sales opportunity record says was sold. During contract to ledger extraction in Claude Cowork, Claude can make that comparison when it has access to the opportunity record. That access comes from adding the Salesforce connector, which is marked optional for this workflow.